Back from a long weekend, the maintainer of an invoice-parsing tool reruns a disconnect script that failed three days earlier. It now returns success with nothing listed, and she is about to close the ticket.

That response proves little. The script calls the Claude API's unlink endpoint, `POST /v1/user_profiles/{id}/unlink`, used with Linked billing in the Claude Platform OAuth beta. After a `503`, repeating the unlink with backoff works within a day of the first request, though it also ends any connection the customer made since.

After a day, a repeat can return `200` with an empty `revoked_connection_ids`. It doesn't revoke what's left of the connections the failed request ended, so they can keep OAuth tokens or billing access. She should send a revocation request to `auth.claude.com` for each `connection_id` stored before the failure, which works at any time.